**registry.mechanism_classes and registry.analog_features**

`registry.mechanism_classes` and `registry.analog_features` are two lists in the `project.json` file of Anthropic's Clinical Trial Forecast skill. The first holds 10-30 classes covering the drugs tested in the chosen indications, at the granularity the literature compares drugs, so an antibody and a small molecule against one target are separate classes. Claude leaves out "other", "non-drug" and "unknown" because the tools add them. The second holds 3-6 features that make another program a precedent regardless of indication.